**Where to start a Grid-wide install of the Claude app**

Beginning from the Slack organization admin dashboard is the wrong way to install the Claude app for a whole Slack Enterprise Grid, because Slack shows the organization-wide choice only to someone starting within a workspace. A Slack Org Owner or Org Admin setting up Claude Tag therefore signs in to one of the Grid's workspaces. From there they open the Claude for Slack listing (claude.com/claude-for-slack), select **Add to Slack**, and pick **Install to entire organization**.